**Q: I capped effort low on one custom role, but a member with two roles can still choose higher. And why can't I turn off Haiku?**

Both results are expected on Claude Enterprise plans. Across a member's custom roles, model access is additive, and the effort limit is the highest cap that any of those roles allows, so the second role's higher cap applies. Lower the cap on every role the member holds to enforce it. Haiku models are always available and can't be disabled. Check the model router (beta) as well: if you turn it on, it overrides model access and effort limits for Haiku 5.5, Sonnet 5.5, and Opus 5.5 in the unified Claude experience for members who have Auto.